A developer at a bike-rental startup wants an agent to fix small bugs in the booking backend. So far she has pasted source files into messages one at a time.

Claude Managed Agents lets her give the agent the repository itself. A GitHub repository is mounted into a session as a session resource, meaning it is attached to that session at a chosen path. In the Java SDK, where Managed Agents sits under `client.beta()`, the attachment is part of the request that creates the session. With `agent` and `environment` already created, she writes:

```java
var session = client.beta().sessions().create(SessionCreateParams.builder()
    .agent(agent.id())
    .environmentId(environment.id())
    .addResource(BetaManagedAgentsGitHubRepositoryResourceParams.builder()
        .url("https://github.com/org/repo")
        .mountPath("/workspace/repo")
        .authorizationToken("ghp_your_github_token")
        .build())
    .build());
```

The repository is named in the session's parameters through `.addResource(...)`, next to the agent ID and the environment ID.